Claude Haiku 5.5 runs the preserved-thinking prefix check, in which the Claude API verifies that the conversation before a replayed `thinking` block is unchanged. The outcome for an edited history follows `prefix_mismatch_behavior`. In `"error"` mode the request returns a 400. In `"drop_block"` mode the failed block is dropped with reason `prefix_binding_mismatch`. With the field unset, the response lists a `thinking_mismatch_allowed` entry. All three results were observed on 2026-10-14. Claude Haiku 4.5 does not run this check, so a harness that was fine on that model can fail on Claude Haiku 5.5.